Step 11 of the earnings-analysis skill in Anthropic's earnings-reviewer plugin assesses rating impact. The skill says to consider an upgrade when results are significantly better than expected and guidance is raised, and to consider a downgrade when results are significantly worse and guidance is cut. Inline or mixed results usually mean the rating is maintained. The decision also weighs the stock reaction (up, down or flat), valuation relative to the new estimates, and whether the risk/reward asymmetry has shifted. The repository states that its agents draft work for professional review and do not make investment recommendations.